**Questions and answers on Claude Tag's judgment in Slack**

*What is a proactive response?*
Claude Tag adds Claude to a Slack channel. A proactive response is one that Claude makes without an @-mention, because it thinks it can be helpful.

*How much did the August 13, 2026 update improve that judgment?*
Anthropic's figure is that Claude became roughly 30% better at determining when to respond proactively and when not to. The company attributes the gain to Claude now using channel-wide context, its memory and the standing instructions it has been given.

*How does Anthropic evaluate whether Claude should have spoken?*
It grades the choices Claude makes, channel by channel, against a rubric. The principles behind the rubric include how useful the comment is, how confident Claude is in the response, and whether there is a person better suited to respond.

*Does Claude Tag treat each conversation as a sealed unit?*
No. Anthropic says the conversations aren't walled off from each other. When a team member posts an update, it lands in the right workstream, that is, the relevant piece of work Claude already has open. When two separate investigations prove to be the same bug, Claude makes the connection.

*What made these calls before the update?*
A lightweight classifier, since removed, made one yes-or-no decision for each new message and did not see the wider context around it.